A Claude Console organization has members, who are people, and it can also hold identities for software. Either of two routes leads code to act under such an identity. One is Workload Identity Federation, and the other is a key that carries the identity type's name, the service account key. In both cases the code is acting as a service account.